**Archiving idle sessions in Claude Code on the web**

Claude Code on the web changed how archiving works for idle cloud sessions, according to the 2.1.340 changelog. When background tasks are running in such a session, archiving it now usually skips the confirmation. The entry carries a warning along with the change: archiving can stop those background tasks.